# How to add an export button to an MCP App view

These steps give a view, which is one rendered instance of an MCP App's UI in Claude, a button that saves a CSV file. The script is TypeScript.

1. Use `@modelcontextprotocol/ext-apps` 1.1.2 or later, which `app.downloadFile` requires.
2. Add `<button id="export">` and an element with `id="status"` to the view's HTML.
3. After `app.connect()` resolves, read `app.getHostCapabilities()?.downloadFile`. Do this every time a view starts, because Claude doesn't offer downloads everywhere a view can appear.
4. Send the request from the click handler, while the view is on screen, so that the user expects Claude's confirmation dialog.

```ts
import { App } from "@modelcontextprotocol/ext-apps";

const app = new App({ name: "Shopping list", version: "1.0.0" });
await app.connect();

const button = document.querySelector("#export");
const status = document.querySelector("#status");

if (app.getHostCapabilities()?.downloadFile) {
  let waiting = false;
  button?.addEventListener("click", async () => {
    if (waiting) {
      return;
    }
    waiting = true;
    let message = "Download started.";
    try {
      const { isError } = await app.downloadFile(
        {
          contents: [
            {
              type: "resource",
              resource: {
                uri: "file:///shopping-list.csv",
                mimeType: "text/csv",
                text: "item,quantity\nmilk,2\n"
              }
            }
          ]
        },
        { timeout: 600_000 }
      );
      if (isError) {
        message = "The download didn't finish.";
      }
    } catch {
      message = "The download couldn't be confirmed.";
    }
    waiting = false;
    if (status) {
      status.textContent = message;
    }
  });
} else {
  button?.remove();
}
```

The handler is attached only where downloads are offered, and the button is removed elsewhere. In that case, offer the content another way, such as text that the user can copy. The `waiting` flag makes clicks do nothing while a request is pending. The status line shows one of three messages: one for a started download, one for `isError`, and one for a rejected promise.

To test it, open the view in Claude and click the button. The **Download file** dialog appears with `shopping-list.csv` listed.